The default summarization prompt is what threshold compaction (the beta `compact_20260112` edit in the Claude Messages API, which summarizes older context at a token threshold) uses when no custom `instructions` are set. Its wording varies by model. Every version tells Claude to write a summary inside `<summary></summary>` tags containing the information needed to continue the task in a future context window. One of the defaults, for example, asks Claude to write down anything helpful, including the state, next steps and learnings.